Products/Market, followed by Financial Analysis and then Leadership, is a suggested order for the later slides of a multi-slide investment banking company profile. Those slides expand on what the first page introduced, and they may use a sidebar, a chart filling the slide, or two columns in a 50/50 or 40/60 split. Fonts and colors stay consistent throughout. The guidance on these free-form pages comes from fsi-strip-profile, a skill in the investment-banking plugin of Anthropic's anthropics/financial-services GitHub repository.